Step 5 of the Video SDK macOS runbook in the partner-built Zoom plugin for Claude is titled "Confirm Cleanup + Upgrade Posture." For cleanup, a Zoom Video SDK app on macOS should leave or end the session and release its helper and client resources. It should also remove its event listeners, which avoids duplicate callbacks when it rejoins. On upgrades, the step says to re-check SDK version compatibility before deployment updates.